An administrator of a Claude Enterprise organization who wants an inventory of every marketplace holding Plugins, whether the organization owns it or an individual member keeps it as a personal one, can get both kinds from one endpoint. The most recently created marketplaces come at the top of the list. That endpoint is List Plugin Marketplaces in the Plugins API, called as `GET /v1/organizations/plugin_marketplaces`. It is closed to Claude Platform (Claude Console) organizations and to any organization that has HIPAA readiness enabled.